**Your Admin API key lists destinations but can't edit them**

If a Claude Console API key views and tests telemetry destinations yet can't alter one, that matches a restriction introduced on December 9, 2026, which covered Admin API keys too. Creating, editing, disabling, and removing destinations moved to other credentials. A person can work in the Claude Console or sign in to the `ant` CLI as an admin. With the CLI sign-in, `ANTHROPIC_API_KEY` must stay unset, and the same holds for the remaining option, a service account's `org:admin` token.